The web search tool and the web fetch tool on the Claude API received two cost-related updates on February 17, 2026. API code execution, which runs code in a sandbox, became free when used with either tool, while standalone usage has its own pricing. Both tools also added dynamic filtering, which uses code execution to filter results before they reach the context window, improving performance and reducing token cost.